A developer's garden-planning agent has a prompt that points to its memory directory, and she worries that the path will change when the agent's tools move to her own server. In Claude Managed Agents (beta), memory stores appear at `/mnt/memory/` in both environment types.

What differs is how they get there. In a cloud environment, where Anthropic runs the sandbox, Anthropic mounts the stores at that path. In a self-hosted sandbox, the stores are downloaded to `/mnt/memory/` and synced by the worker, the program she runs to execute tool calls. Her prompt's path remains valid.

One platform limit applies: on Claude Platform on AWS and Claude Models on Google Cloud (Anthropic managed), only sessions in a cloud environment can use memory stores.